**Q: Our workspace just got Claude Tag and I have no idea what Claude knows about me or what it could take off my plate. How do I find out?**

Ask Claude directly in a direct message (DM), which is the easiest place in Claude Tag to learn what it knows and can do for your work. Two good opening questions:

```
What do you know about me, and what sorts of things can you do for my work?
```

```
What can you access from here?
```

The second question is useful because access differs by location. In a DM, Claude runs on your own Claude account with your own connectors, while a channel's connections stay with that channel.